**Deleting a file with the Claude API: the endpoint and what it returns**

The Claude API removes a file through its Delete File endpoint. A client sends an HTTP `DELETE` request to `/v1/files/{file_id}`, where the braces mark a path parameter, meaning a value that is written into the URL itself. The endpoint has exactly one such parameter, `file_id`. It is a string that holds the ID of the file to delete. To remove the file `file_011CNha8iCJcU1wXNR6q4V8w`, the path becomes `/v1/files/file_011CNha8iCJcU1wXNR6q4V8w`.

Two request headers are listed for Delete File, and both are optional strings: `anthropic-version` and `anthropic-workspace-id`.

The reply is a `DeletedFile` object with two fields:

| Field | Kind | Meaning |
|---|---|---|
| `id` | string | The ID of the deleted file |
| `type` | optional | The deleted object type |

For file deletion, `type` has only one possible value, `"file_deleted"`, which is also its default. The field identifies the kind of object in the response, while `id` says which file was removed.

A successful call comes back with HTTP status 200 and a JSON body of this form:

```json
{
  "id": "file_011CNha8iCJcU1wXNR6q4V8w",
  "type": "file_deleted"
}
```

The file's ID therefore shows up at both ends of the exchange. The client supplies it as `file_id` in the request path, and the Claude API reports the deleted file's ID as `id` in the `DeletedFile` object.